**Q: I'm new to the claude-for-legal plugins and want to map a civil cause of action against our evidence. What papers should I have ready for `/claim-chart`?**

For a civil element chart, which sets the elements of a claim or defense against the evidence, the litigation-legal plugin's `/claim-chart` skill has Claude load the complaint or counterclaim so that it works from the counts actually pleaded. Any answer is loaded too, for the affirmative defenses actually pleaded. Claude is also told to load the relevant pattern jury instruction source and, if the claim is statutory, the governing statute. Finally, the skill calls for the evidence corpus: deposition transcripts, declarations, produced documents and expert reports.